A restriction or ban that Anthropic has placed on an end customer's user profile may not be visible in the profile's data on one platform. The two fields that normally reveal such enforcement actions are `enforcement_actions` and `enforcement_status`, and they aren't always a complete report there. The platform where this caveat applies is Claude Platform on AWS.